Lena maintains a formatter plugin for Claude Code, and its hook passes a user's setting to a script on one command line: `./scripts/notify.sh ${user_config.webhook_url}`. Claude Code v2.1.207 or later won't start the hook, reporting that the substituted value would be re-parsed by the shell.

Exec form solves this. When a hook has an `args` array, each `${user_config.KEY}` plugin option becomes one argument with no shell in between, so characters such as `;` or backticks can't run as code. The shape is:

```text
{"command": "<executable>", "args": ["${user_config.KEY}", ...]}
```

For Lena's hook, that becomes:

```json
{"command": "./scripts/notify.sh", "args": ["${user_config.webhook_url}"]}
```

She has a second option. She can delete the reference from the command and have the script read the `$CLAUDE_PLUGIN_OPTION_<KEY>` environment variable from the hook's environment.